Standing mode, the scheduled sweep of the crm-autopilot skill in Anthropic's small-business plugin, must never do five things on its own: change a deal stage, close a deal or mark it lost, create a deal, send a follow-up, or delete anything. Stage is on the list because it drives forecasts the owner reports to other people. These actions are proposed and wait for the owner, so that the owner can ignore a standing run for a week without anything irreversible happening.